**Why a workflow shows as `custom` in Claude Code telemetry**

When a Workflow tool run uses a user-authored script, Claude Code's OpenTelemetry events show `custom` in place of the script's `meta.name`. An edited copy of a built-in script counts as user-authored, while an unmodified built-in script has its name reported verbatim. To export user-authored names, set this variable:

```bash
export OTEL_LOG_TOOL_DETAILS=1
```

The attribute that carries the name is `workflow.name`, which accompanies `workflow.run_id` on events and never appears on metrics.